Logs from a garden center's wholesale-ordering agent, which uses `claude-haiku-5-5`, show an alternating pattern: apply a catalog filter, ask for a picture of the page, apply another filter, ask again.

The browser use tool (`browser_toolset_20260801`) lets the executor, the application code that runs Claude's calls, fold the picture into the action's own result. After performing a `left_click` on a filter, capture the viewport and add it as an `image` block beside the text acknowledgment. Claude then has the outcome without issuing a `screenshot` call.

Results of `new_tab`, `list_tabs`, `switch_tab`, and `close_tab` are the exception, since each must be exactly one `browser_state` block. When one turn carries several calls, attach the image to the last result that isn't a tab-management call. Resize it first, because the API rejects oversized toolset images rather than downscaling them.